**"Not linked" looks like the neutral, safest choice when making a Claude API key for a new app. Any reason to avoid it?**

There is. Choosing **Not linked** for **Linked account** in the Claude Console creates a workspace key, which is the legacy type of Developer API key. It acts as no one, works only in the workspace where it was created, and stops working when that workspace is archived. New integrations should link the key to a person (a personal key) or to a service account (a service account key). Those two types are tied to an identity, so they don't outlive the person or service account that owns them. For an app that is shared or runs unattended, the service account key is the one to use.